# Zoom Rooms Location Scopes in the Zoom Plugin's OAuth Reference

The Zoom plugin is a Claude plugin for planning, building and debugging Zoom integrations. It lives at `partner-built/zoom-plugin` in Anthropic's knowledge-work-plugins repository on GitHub. Its OAuth skill carries a reference file, `granular-scopes.md`, which pairs Zoom API endpoints with their granular OAuth scopes, the colon-separated permission strings listed for each endpoint. The file credits developers.zoom.us/docs/integrations/oauth-scopes-granular/ as its origin.

The Zoom Rooms Location group is uniform in one respect: all of its endpoints appear twice, once with a scope ending in `:admin` and once with the same scope ending in `:master`. The resource names fall into four families.

**The location itself.** "Add a location" takes `zoom_rooms:write:location:admin` or `zoom_rooms:write:location:master`. "Delete a location" takes that same write scope, and no delete scope is listed for it. Two endpoints share `zoom_rooms:update:location`: "Change the assigned parent location" and "Update Zoom Room location profile". The profile is fetched through "Get Zoom Room location profile" with `zoom_rooms:read:location`.

**The list of locations.** "List Zoom Room locations" has its own resource name, `zoom_rooms:read:list_locations`.

**The structure.** The endpoint names say "location structure", but the scopes say `location_hierarchy`. Reading the structure uses `zoom_rooms:read:location_hierarchy`, and updating it uses `zoom_rooms:update:location_hierarchy`.

**The settings.** "Get location settings" maps to `zoom_rooms:read:location_settings`, and "Update location settings" maps to `zoom_rooms:update:location_settings`.

Each scope shown above without a suffix is completed with `:admin` or `:master`, as in `zoom_rooms:read:location_hierarchy:master`.